Two separate 5-minute limits affect a quiet Claude API stream on Node.js. One belongs to Node's `fetch`, and the other belongs to the Anthropic TypeScript SDK, which by default fails a stream that has started and then received no data for 5 minutes. For Node's limit, pass an `undici` version 7 `Agent` as the `dispatcher` in `fetchOptions`. For the SDK's limit, give milliseconds (or `null` to remove it) on the client or a single request, under the name `streamIdleTimeout`.

```typescript
import Anthropic from "@anthropic-ai/sdk";
import { Agent } from "undici"; // version 7

const fifteenMinutes = 15 * 60 * 1000;

const client = new Anthropic({
  streamIdleTimeout: fifteenMinutes,
  fetchOptions: { dispatcher: new Agent({ bodyTimeout: fifteenMinutes }) }
});
```